Chidi added a brand-new folder of translation files to the project, and his pull request is now stopped with a message saying that nothing in the review rules matches one of them.

That message is the title of the **Claude Approvals** check. It takes one of two forms: **No rule applies to** followed by a file's name in quotes, or **No rule applies to a changed file**. Either way, the remedy in Claude Approvals is a change to the policy.

Chidi should ask whoever maintains the policy file for a rule with no `if` that covers the file. To find that person, he can see who last changed `.claude/approvals.yml` on the default branch. Once the new rule merges, he has one more step: rerun the **Claude Approvals** check on his own pull request.